**Q: One of our marketplace plugins is hosted on GitLab. I figure marking it releases-only in bump-plugin-shas works the same as for GitHub?**

It does not. In the `bump-plugin-shas` action from anthropics/claude-plugins-community, the `releases-only` flag set through `tracking-config` works for github.com sources only. A flagged GitLab or Bitbucket entry is skipped with a warning, and its pin never advances. For a GitHub source, the entry bumps to the commit that the latest published release's tag currently points at. The lookup uses `releases/latest`, counts only non-draft and non-prerelease releases, and dereferences annotated tags. If the entry uses `path:` to name a subdirectory, the release is the latest one of the whole source repository.